**Chapter 08 (Appendix) of "Scaling agentic coding across your organization"**

Chapter 08 is the appendix of Anthropic's guide "Scaling agentic coding across your organization". It holds two worked examples. The first is a project-level CLAUDE.md, a Markdown file of project instructions, written for a sample project called "Project Feline - Cloud Task Scheduler". The second walks through test-driven development with Claude Code, building a user authentication system by writing the tests first and then running them before any implementation exists.